The Claude Code CLI is the right choice on Linux distributions that aren't based on Debian, such as Fedora or Arch, because the Claude desktop app for Linux (beta) requires a Debian-based system. Windows users who work with WSL 2 take another route: they install the Windows version of the Claude desktop app and run their sessions inside their WSL distribution.